**SDK list iterators and empty plugin pages**

List iterators in every SDK except PHP keep requesting pages from the Claude Enterprise Plugins API for as long as `next_page` is set. The CLI behaves the same way, unless it runs with `--format raw`. This matters because List plugins can return fewer than `limit` rows, or none, while more pages remain. In PHP and cURL, you request each page yourself and pass its `next_page` value as `page`.